**How do I shut off direct Anthropic API access on a Claude Code runner VM so that calls go through the Agent Proxy only?**

It takes up to two steps on a Linux VM that uses the nftables egress rule for the self-hosted Agent Proxy (public beta). The rule's `direct_api` set holds the addresses that the runner can reach directly on TCP port 443. First, if you added an `elements = { <api-range> }` line to that set in `/etc/claude-runner-egress.nft`, remove it. Second, empty the live set on the VM:

```bash
sudo nft flush set inet claude_runner direct_api
```

If you never added the `elements` line, the flush command is the only step.